Hyphen or `@` before the snapshot date? On Google Cloud, for Claude models older than the 4.6 generation, the choice depends on who manages the offering. The hyphenated form is the Claude API format, and Claude Models on Google Cloud (Anthropic managed) shares it. These two lines show the difference for Claude Haiku 4.5:

```text
claude-haiku-4-5-20251001
claude-haiku-4-5@20251001
```

The second line follows the pattern `claude-{name}-{major}-{minor}@{YYYYMMDD}`, which belongs to Claude Models on Google Cloud (Google managed).